Searching for a page devoted to Claude Mythos 5.2 turns up nothing obvious for Ibrahim, who builds a contract-drafting tool for freelance photographers. He wants to know what the model can do, whether his Claude API requests need changes, and where it is offered.

Claude Mythos 5.2 is documented together with Claude Fable 5.2, on a page whose title names only Fable: "What's New in Claude Fable 5.2". That page covers capabilities, API changes and availability for both models, which matches his three questions. Its address is `https://platform.claude.com/docs/en/models/fable-5-2/whats-new-fable-5-2.md`. From an agent session, the recommended way to read it is the Claude Platform docs MCP server, a set of documentation tools that includes `search_docs` and `get_doc`. Without those tools, a web fetch tool or `curl` on the URL returns Markdown.